**Q: I juggle several Google Cloud projects and have lost track of which one my terminal points at. Is there a quick way to check before I set up Claude Models on Google Cloud (Anthropic managed)?**

Run this, and gcloud prints the project it is currently using:

```bash
gcloud config get-value project
```

You need a project ID in several places when you set up Claude Models on Google Cloud (Anthropic managed): in the command that grants `roles/claude.user`, and in the `ANTHROPIC_GOOGLE_CLOUD_PROJECT` environment variable that the SDK client and the `ant` CLI read. Since you work across several projects, confirm that the printed one is the project with your active subscription and completed Anthropic organization.